`.name(...)` and `.url(...)` are the two setters used on `BetaManagedAgentsUrlMcpServerParams.builder()` in the Anthropic Java SDK. Together they describe an MCP server reached by URL, for use by an agent in Claude Managed Agents (beta). The built object goes to `.addMcpServer(...)` when the agent is created. It contains no authentication; credentials for the URL are stored in a vault.

```java
var githubServer = BetaManagedAgentsUrlMcpServerParams.builder()
    .name("github")
    .url("https://api.githubcopilot.com/mcp/")
    .build();

// later, on AgentCreateParams.builder():
// .addMcpServer(githubServer)
```